**Requests without prompt caching: the work is discarded**

An uncached request to Claude, meaning one made without prompt caching, keeps none of its computation. Claude tokenizes the prompt, creates embeddings for each token, adds context from surrounding text, and generates its output. Once processing ends and the response has been sent back, the computational work done on the input is thrown away. A later request to Claude through Amazon Bedrock therefore has no saved results to draw on.